**Giving a teammate the state of the work in one message**

A colleague taking over your Slack thread with Claude needs three things: what has been tried, what has been decided, and what remains open. Claude Tag can put all three in a single message, posted in the thread with the complete history sitting above it. To get one, mention `@Claude` in that thread, name the teammate, and ask it to summarize the thread along those three lines. This is the handoff summary.